On his second day, a new analyst at a Medicaid managed care organization jumps straight to producing a decision letter for a request. Claude produces no letter and shows an error, and he wonders what he broke.

Nothing is broken. He is using the Prior Authorization Review skill from Anthropic's anthropics/healthcare GitHub repository, which works in stages called subskills. Subskill 2 (Decision & Notification) depends on `waypoints/assessment.json`, the consolidated assessment that Subskill 1 produces. When that assessment file is missing, the error handling in Subskill 2 tells Claude to display this message:

```
Assessment file not found - Subskill 1 must be completed first. Return to main menu.
```

Subskill 2 builds its decision from the recommendation in that assessment, so it has nothing to work from without the file. The analyst should go back to the main menu, complete Subskill 1, and then run Subskill 2.